**Which guide answers which need in Zoom Video SDK for Web development**

Finding the route to a feature in the Zoom Video SDK for Web is the job of a 4-level navigation map, `concepts/singleton-hierarchy.md`. Problems such as video not displaying, an undefined result from `getMediaStream()` or the deprecation of `renderVideo()` are handled in `troubleshooting/common-issues.md`. The universal 5-step pattern lives in `concepts/sdk-architecture-pattern.md`. These three files, titled Singleton Hierarchy, Common Issues and SDK Architecture Pattern, are what the Zoom plugin's video-sdk/web skill ranks as its "most critical documents".